**URL pattern of the Anthropic managed offering**

Traffic for Claude Models on Google Cloud (Anthropic managed), where Anthropic operates the Claude API for a Google Cloud project, has three recognizable URL traits. The host is `claude.googleapis.com`. Your workspace ID is part of the URL. The end of the URL is a Claude API path, for example:

```
.../invoke/v1/messages
```